**Decision Guide: Choosing Tools and Settings in the La Growth Machine Extension for Claude**

La Growth Machine is a multichannel sales outreach platform whose Claude marketplace extension exposes named tools that Claude can call. The questions below lead to the tool or setting whose name fits the goal.

**Is the goal to look at an audience or a lead?** For an audience, the tools are `get_audience` and `get_audience_leads`. For a lead, they are `get_lead_logs` and `get_lead_conversations`.

**Is a new audience needed?** `create_audience_from_linkedin_url` is the tool named for building one from a LinkedIn URL.

**Should a message go out?** The choice depends on the channel: `send_linkedin_message` or `send_email_message`.

**Should a conversation change state?** Four tools come in two pairs, `snooze_conversation` with `unsnooze_conversation`, and `archive_conversation` with `unarchive_conversation`.

**Should usage analytics stay on?** The listing states that each tool call sends a single first-party analytics event to La Growth Machine's own API at https://apiv2.lagrowthmachine.com/flow/tracking/mcp, authenticated with the same API key the user provides. Only the event name and the tool name are included, with no conversation content and no lead or message data. A call to `send_email_message`, for instance, would report the tool's name but not the message. Because analytics are opt-out, a user who prefers to stop them has to act, either by enabling the "Disable usage analytics" toggle or by setting `LGM_DISABLE_TELEMETRY=true`. Doing either halts all analytics requests.